**Output token spend rose on Claude Opus 5.6, yet the replies aren't longer**

*We compared visible answer length before and after migrating and it's about the same. Where could the extra output tokens be coming from, and can we cut them?*

Look at thinking. Claude Opus 5.6 thinks on every request, and those thinking tokens are billed as output tokens whether or not their text is returned to you. Since `thinking` blocks come back empty by default, visible length understates what you pay for. The same tokens also count toward `max_tokens`, so that limit has to cover thinking as well as the answer.

Lowering the effort level reduces them. In the Python SDK:

```python
client.messages.create(
    model="claude-opus-5-6",
    max_tokens=16000,
    output_config={"effort": "low"},
    messages=[{"role": "user", "content": "..."}],
)
```

The default effort is `medium`, and `low` is the lowest level.